The cash-flow-snapshot skill in Anthropic's small-business plugin honors four output preferences besides its default HTML visual artifact: docx, md, notion and canva. The forecast page's content then arrives as a DOCX or markdown file, as a Notion page created via the connector (to a named destination, never overwriting), or as a Canva Doc created via the Canva connector (a new design each run, named with the date, with tables turned into lists). If Notion or Canva is not connected, Claude falls back to the visual artifact and says that is why. The XLSX workbook still ships alongside.